**Logging, instance constants and closing the Python client**

Logging setup reached Anthropic's Python client on 2023-10-13, in release 0.4.0. Reading constants from a client instance had been possible since 2023-08-01, when release 0.3.8 added them there. Handlers for closing a client were the oldest of the three, arriving on 2023-07-29 with release 0.3.7. The version numbers all refer to anthropic-sdk-python, the Anthropic Python SDK.